**Rejected tool classes and the deprecated `group_type` in Java**

A tool class or an output class that cannot be instantiated has been rejected by the Java client since 2026-09-18. From that date, `group_type` on rate limits was deprecated, and `group` with `display_name` was added to them. The tool runner's `compactBeforeNextTurn()` and the `BetaRunnableTool` type arrived alongside those changes, all in version 2.64.0 of the Anthropic Java SDK.